Can every piece of data in a Claude Managed Agents session stay on a customer's own infrastructure? Tool execution and the sandbox filesystem can. The contents of attached memory stores cannot: they remain stored by Anthropic, and the sandbox receives a copy for the session. The arrangement that keeps the tools and filesystem under customer control is the self-hosted sandbox.